How many plugins came from the build pipeline, and how many did people make by hand? A construction firm's platform team has been guessing from naming habits. The plugin object in the Claude Enterprise Plugins API records the creator in `created_by`. A person working in claude.ai appears as a `user_actor`, and an API key appears as an `api_actor`:

```json
{"type": "user_actor", "user_id": "user_...", "email_address": "..."}
{"type": "api_actor", "api_key_id": "apikey_..."}
```

Counting by `type` answers the question, and `api_key_id` shows which key did the creating. The tally needs three allowances. A person's `email_address` might be `null`. Other actor types might appear, so unrecognized values need their own bucket. The whole field is `null` when no creator is recorded, as with plugins synchronized from Git.